**`container` and `tools`: how they divide the work for Agent Skills**

`container` and `tools` are the two Claude Messages API parameters that Agent Skills (packaged task instructions and files) depend on. The `skills` list in `container` selects which skills are available inside the execution container. The `tools` array supplies the code execution tool, because skills execute via code execution. Every request must include both. In Python:

```python
container={"skills": [{"type": "anthropic", "skill_id": "xlsx", "version": "latest"}]},
tools=[{"type": "code_execution_20260521", "name": "code_execution"}],
```